A session cost that looks inflated after several resumed Claude Agent SDK calls can be the result of adding results together. From Claude Code v2.1.277, every result in a resumed or forked session already contains what the session spent earlier, because Claude Code writes the totals to the session transcript on a normal process exit and loads them again for the later call. The correct session figure is a single value, the `total_cost_usd` on the most recent result, and it is an estimate made on the client rather than billing data.